**Q: On Claude Sonnet 5.6 I instruct the model to use my tool and I set `"strict": true`. My code still crashed once because no tool call came back. Why?**

Neither measure guarantees a call. Claude Sonnet 5.6 doesn't accept forced calls, so `tool_choice` stays at `auto`, and the model might answer without the tool despite the prompt. Strict tool use, turned on with `"strict": true` in the tool definition, handles a different concern: each completed call matches the tool's `input_schema`. Whether a call happened is something your code has to check. In the Python SDK for the Claude Messages API:

```python
calls = [b for b in response.content if b.type == "tool_use"]
if not calls:
    handle_plain_answer(response)  # your own function
```